**`project_number` inside a bucket entry**

The `project_number` field in each `storage["buckets"]` entry identifies the Google Cloud project that holds that bucket. It comes from Terraform's output, along with `bucket_name`. It is a separate value from the first argument of the beta Python SDK method `data_controls.update`, which is the number of the project that calls Claude under Enterprise Frontier Safeguards (EFS, beta). Buckets may live in the calling project or in another linked one.

```python
client.beta.organization.providers.google.projects.data_controls.update(
    "123456789012",  # project that calls Claude
    storage={
        "type": "enabled",
        "buckets": {
            "us": {
                "project_number": "BUCKET_PROJECT_NUMBER",  # project holding the bucket
                "bucket_name": "YOUR_BUCKET_US",
            },
        },
    },
)
```